A solutions architect has staff using an AI assistant by hand every day and must now decide which of their workflows deserve to be built into company systems. Jamf's method is recorded in Anthropic's case study of its Claude rollout. The company had documented 285 use cases across all 16 departments, and that library served as a pipeline for identifying which workflows merit deeper integration. For the more deeply embedded use cases, Jamf had API-based implementations underway, at the time of the case study, through Claude on Amazon Bedrock. Amazon Bedrock is a platform for building generative AI applications and agents at production scale. Jamf split the roles by design: Claude Enterprise handles broad employee knowledge work, and Claude on Amazon Bedrock handles developer-controlled API access.